**What's the approach for unit-testing Rust code that calls the Claude API? I was about to write my own fake HTTP server.**

The Claude API Rust SDK (the beta `anthropic` crate) already includes a mock. Enable it as a dev dependency through the `test-util` feature:

```bash
cargo add --dev anthropic --features test-util
```

A test then takes three steps: create the mock, queue a reply, and hand the mock's client to the code under test.

```rust
let api = anthropic::transport::mock::MockHttpClient::new();
api.push_message(Message::mock("Hi"));
let client = api.client();
```

`push_message` queues the reply, and `Message::mock("Hi")` builds it. Pass the value from `api.client()` to your function in place of the real client.